New technicians at an elevator maintenance company keep asking the same questions about fault codes, and the answers sit in an in-house wiki of repair notes. A developer has already put a Model Context Protocol (MCP) server in front of the wiki with a search tool, but it answers only on the company network, so Claude has no way to call it.

Searching an internal knowledge base whose MCP server is private is a typical job for an MCP tunnel, which gives Claude a path to that server. The tunnel's connections begin inside the company network, so no inbound firewall rules are required.

Where the technicians ask their questions decides the product. A custom helper app built on the Messages API or Managed Agents uses Claude Platform, where MCP tunnels are a research preview that must be requested. Technicians working in claude.ai use Claude Enterprise, with access arranged through the Anthropic account team.